# `gateway.replicaCount` from start to finish in an MCP tunnel certificate option change

On a Claude Enterprise MCP tunnel deployed with Helm, changing the certificate option means running a second install beside the first for a while. The Helm value `gateway.replicaCount` is chosen before that overlap starts and can be revisited after it ends. The table follows a tunnel that has one default Helm install and no added hosts.

| Moment | First install | Second install | Tunnel clients |
|---|---|---|---|
| Before the change | 2 | not deployed | 2 |
| Both installs connected | 2 | 1 | 3 |
| First install removed | gone | 1 | 1 |
| After the optional raise | gone | 2 | 2 |

**Why the second install starts at `1`.** A tunnel client is a pod or a host, and the count covers every install on the tunnel. The total has to stay at three or fewer, or one client can be refused. A default Helm install already runs two, which leaves a single slot, so the new install sets `gateway.replicaCount` to `1`.

**What permits the move from row two to row three.** The second install must pass the tool call test on its setup page. In this sequence, the first install stays until that test passes.

**When the count goes back up.** The final row is optional and exists only on Helm. It comes last in the procedure, after the first install is removed and after any hosts that were taken out along the way are added back. At that point you can raise the second install's `gateway.replicaCount` to the value that the first install had, `2` in this example, and apply the change.